A subtitle-translation service needs two numbers before it splits a film script into pieces: how much text a Claude model can take in, and how much it can write back. The developer read `max_tokens` from the model's metadata, assumed it was the input limit, and cut scripts far smaller than necessary.

On a model object from the Claude Models API, the two limits have separate fields, and both are integers. `max_input_tokens` is the context window. `max_tokens` is the maximum number of output tokens. In the Python SDK:

```python
m = client.models.retrieve("claude-opus-4-8")
context_window = m.max_input_tokens
output_limit = m.max_tokens
```

For Claude Opus 4.8, the Models API response shows 1000000 for `max_input_tokens` and 128000 for `max_tokens`. The script going in is measured against the first field, and the translation coming out against the second.